**The notebooks are nice, but do the Claude Cookbook's agent SDK tutorials only exist as cells? I want full code I can study before building my own integration.**

Each of the three agents has a complete implementation in its own directory. As of September 12, 2025, the series placed them in `research_agent/` (Notebook 00), `chief_of_staff_agent/` (Notebook 01) and `observability_agent/` (Notebook 02). They are offered as inspiration for integrations into your production systems.

As one example of what you will find, `observability_agent/agent.py` wraps the observability pattern in a reusable Python function that handles activity display, context reset and result visualization internally:

```python
from observability_agent.agent import send_query
```